Teams that already store eval results for their Claude app in a format they like can keep that format, on one condition: the full transcript, `usage`, cost and grade recorded for a case must all come from a single model call. Teams with nothing in place should write the first run to `.claude/hillclimb/<flow>/baseline/`. If a hillclimb loop follows later, its `v1/`, `v2/` and subsequent directories appear as siblings under that same parent.